A nightly batch job at Matteo's logistics company assumes the same AWS role many times, and he expects to have to merge dozens of session entries by hand to learn what that role costs. He does not need to. In the Claude API's Get Cost By Dimension endpoint (`GET /v1/organizations/analytics/cost`, beta, header `anthropic-beta: analytics-usage-cost-2026-08-24`), grouping by `actor` returns cloud-platform identities as `federated_actor` objects, and their `subject` is the provider's identifier for the caller.

On `aws`, `subject` is the IAM principal ARN, so one role is one actor across its sessions. On `gcp`, it is the caller's IAM principal identifier as Google Cloud reports it, such as `serviceAccount:<email>`, `user:<email>` or a `principal://...` URI. The field can be null, so Matteo's code checks for that. Federated identities have no tagged ID, so he narrows the report with `actor_types[]=federated_actor` rather than `actor_ids[]`.